Inside a ceramics factory's network, staff reach most tools by private addresses such as `http://10.0.4.20`. The developer of its quality-inspection agents assumes the same style will serve as the link target in warning emails, since nothing leaves the building.

A self-hosted Claude Managed Agents server is stricter about `console.url` (environment variable `CMA_CONSOLE__URL`), the address where people open the console and the one that risk detection alerts link to. It must use `https`, and it must have no path. Plain `http` works for `localhost` or a loopback address and for nothing else. `10.0.4.20` is private but not loopback, so the exception doesn't cover it. A valid entry looks like this:

```yaml
console:
  url: https://agents.example.com
```

A value such as `https://agents.example.com/console` would break the path rule. On Docker Compose and Kubernetes, this setting goes in the settings file.